Ben builds a quick-reply tool for a customer service desk. He plans to move it to Anthropic's newest everyday model and wants to know whether the model's reasoning step before answering is something he can leave switched off.

With Claude Sonnet 5.6 it is not optional. Anthropic's announcement of the model stated that thinking, the model's reasoning before its final response, is now always on in Sonnet 5.6. Ben should design his tool on the assumption that requests to `claude-sonnet-5-6` on the Claude Platform involve thinking. A related change affects what he can show users: on both Sonnet 5.6 and Claude Opus 5.6, thinking summaries no longer stream. Input and output token prices for Sonnet 5.6 match those of the 5.5 models.